**The `escalate` custom tool in the MongoDB Atlas fraud-review agent**

`escalate` is the custom tool that provides human-in-the-loop review in the Claude Cookbook's MongoDB Atlas fraud-review agent, built on Claude Managed Agents with the Python SDK. The application's loop sends an `escalate` call to a `resolver` function, which obtains a person's verdict, instead of to a data handler. The session waits at its `requires_action` pause in the meantime. The verdict returns to the agent as the tool result `{"human_decision": ...}`.

```python
if call.name == "escalate":
    result = {"human_decision": resolver(call.input)}
```